**I'm new to the Claude for Financial Advisors plugin. My understanding is that the rebalance review puts a table right after the draft plan showing where each asset class would end up. Is that right?**

Yes. In the drift-analysis template of the portfolio-rebalance-review skill, part of Anthropic's Claude for Financial Advisors plugin, a "Before / After" section follows directly after the draft rebalance plan. It is a four-column table:

```
| Asset Class | Target % | Current % | After Draft Plan % |
|---|---|---|---|
| | | | |
```

Each row lets the advisor read an asset class's target percentage, its current percentage, and the percentage it would hold after the draft plan. Like the draft plan, this table appears only on a full rebalance prep.